In the logs of a subtitle-checking tool, a developer spots an odd last entry. The response from Claude Opus 5.5 ends with a status note saying that it was interrupted, and no answer follows. The app had assumed that every note comes before a tool call.

Usually it does. A progress update, the short note that Claude writes between tool calls, arrives as a thinking block just ahead of the call that it introduces. A response that gets cut off is the exception: it can end with a progress update that reports the interruption. The tool should treat that run as unfinished work to continue. Since a cut-off response can end this way but may not, a missing note does not prove that the run completed.

The text shows on the Messages API, in beta, with `thinking.display` set to `"updates"` and the beta `thinking-display-updates-2026-08-18`.